Step 3 of the memo skill (`/legal-clinic:memo`), part of the legal-clinic plugin in Anthropic's claude-for-legal GitHub repository, is titled "Identify strengths, weaknesses, open questions." It instructs Claude to write a separate part of the case analysis memo and to place it after the IRAC blocks. IRAC is the Issue, Rule, Application, Conclusion structure that the skill scaffolds for each legal question. The added part has three headings of content: strengths, weaknesses and open questions.